A former sell-side associate has just joined a small fund, and she already does much of her reading and drafting in Claude. She wonders whether a stock research service exists that she could attach to Claude instead of keeping a separate window open all day.

One option is Pinegap, which describes itself as an "AI-powered Equity Research Platform." Pinegap is listed as a plugin in the Claude marketplace, at claude.com/marketplace/plugins/pinegap. The listing carries an "Add to Claude" link, which opens in a new tab, and that link is how she would add the plugin. Below the short description, the listing names the tools that come with Pinegap, among them company-profile, stock-lookup and market-quote, so she can check whether its coverage suits her work before she adds it.